`ask_legalbrain` is the one tool shown in the Claude marketplace listing for the Legal Brain Agent MCP server. It is the only entry under the listing's "Tools" heading. The server, developed by Bengo4.com, lets lawyers and corporate legal professionals access a Japanese legal database directly from Claude, and using it requires a paid LegalBrain エージェント (Legal Brain Agent) contract.